# How Anthropic-managed git authenticates a self-hosted session

Claude Code self-hosted environments, in public beta on Team and Enterprise plans, run cloud sessions on runners that you deploy inside your own network. A runner started with `--use-anthropic-git-proxy` asks Anthropic to serve git for its sessions. This arrangement is called the Anthropic git proxy, or Anthropic-managed git.

When Anthropic serves a session, the runner's clone and the session's own fetches and pushes all pass through Anthropic. The session's own short-lived token authenticates them. The GitHub credential that Anthropic then uses depends on the kind of session:

| Session kind | Credential Anthropic uses |
|---|---|
| User session | The GitHub OAuth token stored for the session's creator |
| Bot or agent session | Your organization's GitHub App installation token |

The runner's URL rewrite flags, `--git-host-rewrite` and `--git-ssh-rewrite`, do nothing for a repository that the proxy serves.

Anthropic decides session by session whether to serve git, and a runner on Claude Code v2.1.267 or later records each outcome. A served session produces a `[runner:session]` line containing `governed git ACTIVE`. An unserved one produces a single `[runner:warn]` line containing `the server withheld Anthropic-managed git for this session`. When neither line appears and the runner predates v2.1.267, update the runner.

GitHub REST calls can take the same path. On a runner image without the GitHub CLI, Claude Code v2.1.287 or later can provide a built-in `gh` whose requests go through Anthropic-managed git. Anthropic supplies the GitHub credential on its side, so the image holds no GitHub token for it. The `--jq` option works only if the image has `jq`. Serving `gh` is also a per-session decision: the `governed git ACTIVE` line shows `gh_path_shim=true` when the session's `gh` is served, and otherwise the session has no `gh`.